The first ethical precondition in the `cold-start-interview` skill of Anthropic's `legal-clinic` plugin (repository anthropics/claude-for-legal) is "Account tier and data-handling terms." It has the law school clinic confirm which Claude account tier it is on and what the applicable terms say about client data. According to the skill, Team, Enterprise, Work, Education and individual accounts carry different guarantees about retention, use for training and subprocessor handling. The answer is then documented in the plugin config, the CLAUDE.md file that setup writes for the clinic.